The owner of a repair shop has a working inquiry form but wants it to do more: help customers as they fill it in, pull in information from an outside source, and alert another system when a submission arrives.

Through the Ninout connector, Claude can configure four kinds of extras for a form. They are AI-assisted input support, external data lookups, webhook notifications, and external service integrations. A webhook notification is a message sent automatically to another system's web address.

The connector's tool list includes `create_ai_lookup`, `create_lookup`, and `create_service_integration`. The owner describes each addition in conversation with Claude, with no admin screen required. Her shop needs an account for Ask One, CREATIVE SURVEY, or Fan Fan Fan, plus a contract for the Ninout MCP option, before she can use the connector.